**Does Claude register an end customer automatically the first time I send a message on their behalf?**

No, registration is its own step. On the Claude API, an end customer is represented by a user profile, and two SDK calls are involved. First, `client.user_profiles.create(...)` in Python (`client.userProfiles.create` in TypeScript) registers the customer and returns the profile. Second, you hand that profile's `id` to `client.messages.create`, in Python as `user_profile_id=profile.id`, which attributes the request to that customer.

The two calls run at different frequencies. Create the profile once per customer and save the `uprof_` ID on your customer record, because creation isn't idempotent. The ID then goes on every request made for that customer. A request sent without a profile isn't attributed to any customer.